Lena is prototyping a flashcard generator for language students on a Windows laptop. She signed in to the Claude API with the `ant` command-line tool from a Linux shell on that laptop, then started her script from Windows itself. The script doesn't find her sign-in.

On Windows, `ant` can be installed inside Windows Subsystem for Linux (WSL) with the curl install command:

```bash
curl -fsSL https://platform.claude.com/install/ant.sh | sh
```

That route carries a condition. When the sign-in with `ant auth login` is done inside WSL, the code that calls Claude has to run inside WSL too, so that it finds the sign-in. Lena signed in within WSL and ran her program outside it. Her fix is to open the WSL shell and launch the flashcard script from there.